Async tools on the Claude Messages API, available on select models such as Claude Sonnet 5.5, assume that the application runs its own tool loop. The application answers a slow call right away, does the waiting, and sends the result when it's ready. Developers who would like Anthropic to run the tool loop have another option: async tools in Claude Managed Agents.